**Mentoring conversation: three kinds of 404 on Claude Platform**

*New engineer:* The Safety Cases API gives me 404. Does that mean the data is gone?

*Mentor:* It depends on which request fails. Are you listing Safety Cases or reading flagged messages?

*New engineer:* What changes if it's the list?

*Mentor:* Then you review your setup against each "Get access" step. A 401 or 403 on the list request is handled the same way.

*New engineer:* Listing works. All of my message reads fail, and I'm using a Developer API key.

*Mentor:* On Claude Platform, that key produces exactly this 404. Send an access token for flagged messages, and unset `ANTHROPIC_API_KEY` and `ANTHROPIC_AUTH_TOKEN` if they hold other credentials.

*New engineer:* Suppose every read still fails with the right token.

*Mentor:* Check your requests against the limits on message reads and try again later. If nothing changes, ask our Anthropic account team about two things: whether Anthropic has turned on message reads for our organization, and whether we still have Anthropic's approval to turn off Anthropic Human Review.

*New engineer:* And if most reads work but one message stays at 404?

*Mentor:* On Claude Platform, the possible causes include these four. The message expired or isn't flagged anymore. None of our Safety Cases lists it. We sent it with a user profile, and your credential can't read messages of that kind. Or the `anthropic-user-profile-id` header doesn't match the message.

*New engineer:* So I identify the request type first, then count how many reads fail.

*Mentor:* Yes, and start by replacing that Developer API key.